A backend developer at a hotel chain, Tomás, has been handed a key and wants Terraform to use it without typing it into a file that the whole team edits.

In the Anthropic Terraform provider, the `api_key` argument is marked sensitive and accepts an API key or an Admin API key. It can also be set through the environment. The variable is `ANTHROPIC_API_KEY`, or `ANTHROPIC_AWS_API_KEY` when `platform` is `aws` for Claude Platform on AWS. Tomás uses the default `anthropic` platform, so he exports `ANTHROPIC_API_KEY` and leaves the argument out.

Two limits apply. `api_key` isn't available when `platform` is `google_cloud` or `bedrock`. It also conflicts with `auth_token` and `profile`, so a provider block that sets `api_key` can't set either of those arguments as well.